# Where each kind of text belongs in a cached Claude API request

Prompt caching on the Claude API lets a request read an already processed prefix cheaply instead of writing it again. The match is byte-exact and follows a fixed order: tool definitions first, then the system prompt, then messages. One altered byte invalidates everything that comes after it, so position decides how much a change costs.

| Position | What belongs there |
| --- | --- |
| `tools` | Definitions that stay identical between requests |
| System prompt | Stable instructions, with no timestamp or queue position ahead of them |
| Earlier turns | Exactly what was sent before, outdated status lines included |
| End of the newest user turn, past the last breakpoint | Text that differs on every request |

**Breakpoints.** A cache breakpoint marks a point in the request up to which content is cached. With automatic caching, the platform chooses these points and the developer places none. With explicit cache breakpoints, the developer chooses. One layout that has worked in practice uses three: one on the system block, and one on each of the two latest user turns. The Claude API skill in Claude Code produced that layout for the code behind Anthropic's caching measurements.

**The last two rows work together.** Suppose turn 3 ended with "Open tickets: 12" and turn 4 needs "Open tickets: 9". The new count goes at the end of turn 4, and turn 3 keeps its stale "12". Correcting or deleting the old line would alter the prefix.

**Size gives no protection.** Anthropic tested a status line just 25 tokens long. At the front of the system prompt, it made every request write the whole conversation to the cache. At the end of the newest user turn, the cache read stayed intact.